With `scope_id` set, the Files API List operation returns only the files that one Claude Managed Agents session wrote to `/mnt/session/outputs/`. Without it, List returns all files uploaded to the account. The filter is a query parameter in `GET /v1/files?scope_id=...`, and the SDK passes it together with the Managed Agents beta (TypeScript-style syntax):

```ts
client.beta.files.list({ scope_id, betas: ["managed-agents-2026-04-01"] })
```